Holding an inventory of the firm's software, a chief information officer wants to see which systems Claude could reach directly. Connectors give Claude access to a specific data source, and Anthropic's guide to Claude for the legal industry lists those it considers most relevant to legal organizations. For contract lifecycle and drafting, it names Docusign, Ironclad and Definely. Document management is covered by iManage and NetDocuments. Trellis and Midpage serve legal research and case law. Box and Datasite fall under deal rooms and transaction documents. For e-discovery and review, the list has Everlaw, Relativity and Consilio. If her firm stores documents in NetDocuments, runs deals in Datasite and reviews evidence in Relativity, all three appear on that list.